To get from a lagging marketing metric to a proven fix, a team first identifies what falls short of target or benchmark, then diagnoses whether the trouble lies in impressions, clicks, conversions or retention. It hypothesizes a cause among audience, message, creative, offer, timing or technical issues, and prioritizes high-impact, low-effort fixes. An experiment tests the hypothesis, measurement shows whether the metric improved, and wins are scaled broadly while inconclusive or failed tests are iterated on. These seven steps form the optimization process in the performance-report skill of Anthropic's Marketing plugin.